A developer on a video-game support chatbot is editing hand-written IAM policies so that the Amazon S3 bucket registered with Anthropic can use a new encryption key. She has a list of roles in front of her and isn't sure which ones need the key, or whether granting access is the only edit.

Customer-owned storage in Enterprise Frontier Safeguards, a Claude Platform beta, has a clear rule for roles created with your own tooling. Every IAM role except `media-erasure` must be allowed to use the new key. The `transcripts` and `review` roles need a second look, because their write conditions name the key, and the new key has to be allowed in those places as well.

The role edits come after she deletes the existing External Storage registration. Next she updates the new key's policy, sets the bucket's default encryption, and registers and activates the bucket again.